Switching modes in Claude Code is possible at any point in a session. The four modes follow a fixed cycle, with Auto first, Manual second, Accept edits third and Plan fourth. For example, someone in Auto mode, which runs without routine prompts, might want Manual mode, which asks before file changes and most commands. The key combination that moves through this cycle is Shift+Tab.